**User profile** is the label under which the Claude Console's **Logs** page shows the `uprof_` ID of a Claude API request, provided that the request carried one. The page covers Messages API requests from the last 30 days. It leaves out batch requests and requests from Claude Code, the Claude Agent SDK and Claude Managed Agents, so it can't be used to check attribution for those.